The quickest key to hand, for the developer of a dental-supply reorder assistant, is the account owner's. It can read stock levels, which the agent needs, but it can also place orders and delete products.

Storing it in a Claude Managed Agents vault (the credential store) keeps the value write-only, yet does not reduce its power. The agent can do anything the key allows. A key with broader permissions than the task needs increases the blast radius, the amount of damage possible, if the agent behaves unexpectedly.

The developer should issue a read-only stock key at the supplier and store that one. On an environment-variable credential, `networking.allowed_hosts` adds a different control:

```json
{ "networking": { "type": "limited", "allowed_hosts": ["api.example.com"] } }
```

It limits which hosts the secret can be substituted for. What the agent may do at an allowed host still depends on the key's own permissions.